# Troubleshooting: `Invalid signature in thinking block`

**Symptom.** A Claude API request fails with a 400 reading `Invalid signature in thinking block ... bound to a different conversation`.

**Cause.** The application edited the conversation history and replayed it with thinking blocks, the model's reasoning from earlier turns, still in it. Claude Fable 5.2, Claude Mythos 5.2, Claude Opus 5.6 and Claude Sonnet 5.6 return this error on every account. Claude Fable 5.1, Mythos 5.1, Opus 5.5, Sonnet 5.5 and Haiku 5.5 return it with preserved thinking.

**One-time recovery, by stripping.** Remove the thinking block that the error names and every thinking block that follows it, then retry. Text and tool calls remain in place. The removal has to cover all thinking blocks when the history holds `role: "system"` messages or has two messages of the same role in a row.

**One-time recovery, by setting.** The other route is `prefix_mismatch_behavior: "drop_block"`. It requires thinking to be on, so it is unavailable with `thinking: {type: "between_tools"}`, the setting that turns thinking off on Claude Sonnet 5.5.

**A second 400 during the repair.** The message `block_binding: Extra inputs are not permitted` means that `thinking.block_binding` went out without the `thinking-binding-controls-2026-08-01` beta header. Add the header on a platform that offers this controls beta. Anywhere else, take `block_binding` out and use strip-and-retry.

**Prevention.** Keep the transcript append-only. Changes that used to be edits become mid-conversation `role: "system"` messages or tool-change messages, turn-scoped `clear_at` reminders that are never deleted, server-side context editing, and summary-only compaction.